A typo is all it took: the startup script for a furniture-assembly help bot says `ANTHROPIC_PROFILE="stagin-profile"`. The developer assumed the rule ID, organization ID and token file also present in the environment would act as a safety net, but the bot fails with an error.

`ANTHROPIC_PROFILE` names a configuration profile, which the Anthropic SDK loads from `<config_dir>/configs/<name>.json`. It takes precedence over the Workload Identity Federation environment variables such as `ANTHROPIC_FEDERATION_RULE_ID`. When the named profile is missing, the SDK reports an error instead of trying the next credential source.

There are two ways out. Correcting the name makes the SDK load `<config_dir>/configs/staging-profile.json`:

```bash
export ANTHROPIC_PROFILE="staging-profile"
```

Alternatively, `unset ANTHROPIC_PROFILE` lets resolution continue to the federation variables. In both cases, a constructor argument, `ANTHROPIC_API_KEY` or `ANTHROPIC_AUTH_TOKEN` would still rank higher.